`client.userProfiles()` is the entry point for user profiles in the Claude API Java SDK, a non-beta feature. It offers three calls: `.create(...)` makes a profile, `.retrieve(id)` fetches one by its id, and `.list()` lists them. The returned profile id is then passed with `.userProfileId(id)` on `MessageCreateParams`, the request type of the Messages endpoint.

```java
client.userProfiles().retrieve(id);
client.userProfiles().list();
```